Marcus, a customer support lead, types `@Claude` at the start of every Slack message he wants Claude to see, including the fifth follow-up in a thread about refund macros. He wonders whether Claude would miss his corrections if he dropped the habit.

With Claude Tag, which is Claude working in a Slack workspace, the mention matters in some places and is unnecessary in others. In a channel, an `@Claude` mention guarantees a response, so Marcus should use it when he starts a new task there. Once Claude is in a thread, it reads every reply in that thread, so his follow-ups reach it without another mention. A one-to-one DM works without mentions too, because every DM message reaches Claude. Marcus can tag Claude once in the channel and then write plain replies in the thread.